Midway through a reorganization of a brewery's batch-notes agent, the head brewer says the wrong season's conversations were fed in. The developer wants it stopped now and wants to record what it consumed.

The job is a dream in Claude Managed Agents (research preview on the Claude API), which builds a new memory store from an existing store and past sessions. One Python SDK call stops it:

```python
client.beta.dreams.cancel(dream.id)
```

A `pending` or `running` dream moves to `canceled` immediately. Sending the call again to a `canceled` dream is an idempotent no-op, though a `completed` or `failed` dream returns 400.

The token count settles later than the status does. For a few seconds, the `usage` fields might keep updating while in-flight work winds down. To log the final figure, poll with `client.beta.dreams.retrieve(dream.id)` until `usage` stabilizes.